The `stop_reason` field on a Claude API response says why generation ended, and three of its values mean that a structured output (a reply held to a JSON schema) may be unusable. `"refusal"` means Claude declined for safety reasons, so the output may not match the schema. `"max_tokens"` means the output may be incomplete and `max_tokens` should be raised. `"schema_enforcement_failed"`, on Claude Opus 5.6 and Claude Sonnet 5.6, means the output never matched. Test the field before parsing, as in this Python check:

```python
unusable = response.stop_reason in (
    "refusal",
    "max_tokens",
    "schema_enforcement_failed",
)
```